Andy Reed, a content designer at Brex, built a Figma plugin with Claude Code, Anthropic's agentic coding solution. The plugin automatically reviews designs against Brex's standards. Anthropic's October 2025 article on Brex presents it as one of the tools Reed never imagined he would create. Describing the experience of working with Claude Code, he said, "It feels like I have the world's best intern."